**Decision guide: when does Claude Cowork need the desktop app?**

Claude Cowork, Anthropic's agentic tool for multi-step knowledge work, runs in several places. Claude Desktop for macOS, Windows, and Linux (beta) offers it on all paid plans. The web and Claude Mobile offer it on Pro, Max, Ultra, and Team plans (in beta on Team), and on Enterprise plans when an owner enables it. These questions show whether a given piece of work is tied to Claude Desktop.

**Are you using a live artifact that was created before August 19, 2026?**
If so, use Claude Desktop. Live artifacts from before that date work through the desktop app only.

**Does your plugin include a local MCP server?**
A plugin bundles skills, connectors, and sub-agents into one package. When that package contains local MCP servers, it functions only through the desktop app.

**Is the session local?**
On Pro, Max, and Ultra plans, a task started on your computer before October 6 is a local session. Leave Claude Desktop open from the start of the task to the end, and keep the computer awake. Closing the app or letting the machine sleep may end the session.

**Is the session in the cloud?**
A cloud session keeps running in the background while you are away. To check on it, open the session from whichever surface is at hand, such as your phone after starting the work at your desk.

| Situation | Where it works |
|---|---|
| Live artifact created before August 19, 2026 | Desktop app only |
| Plugin with local MCP servers | Desktop app only |
| Local session | Desktop app, open throughout |
| Checking a cloud session | Any surface |